To see more than the chat answer after asking a question about a contract corpus, a user of the experimental Claude for Healthcare plugin queries the local database. It keeps the whole run, meaning the findings, their citations, the judgment calls and the learned facts, and the Contract Reasoning skill writes nothing beyond that. The tool for querying this record is named `sql`.